# Code review: a draft `SKILL.md` for a dice-rolling Agent Skill

An Agent Skill is defined by a `SKILL.md` file inside a folder. A developer submitted this draft in a folder named `roll-dice`:

```markdown
---
name: dice-roller
description: Dice helper.
---

Handles dice.
```

**Layout: approved.** A minimal `SKILL.md` begins with frontmatter between `---` lines and continues with instructions in Markdown. The draft has that shape. The three comments below concern what each part contains.

**`name`: change required.** This field is a short identifier for the skill, and it must match the name of the skill's folder. The folder is `roll-dice` and the field says `dice-roller`, so the field should become `roll-dice`.

**`description`: change required.** The description tells the agent when to use the skill, and it is how the agent decides whether to activate it. "Dice helper." names a topic but never says when the skill applies. State what the skill does and which requests call for it.

**Body: change required.** Everything below the frontmatter is the set of instructions that the agent follows when the skill activates. "Handles dice." gives the agent nothing to follow, so the body needs an actual procedure.

Suggested revision:

````markdown
---
name: roll-dice
description: Roll dice using a random number generator. Use when asked to roll a die (d6, d20, etc.), roll dice, or generate a random dice roll.
---

To roll a die, use the following command that generates a random number from 1
to the given number of sides:

```bash
echo $((RANDOM % <sides> + 1))
```

Replace `<sides>` with the number of sides on the die (e.g., 6 for a standard
die, 20 for a d20).
````

In the revision the identifier agrees with the folder, the description names the triggering requests, and the body holds a command to run.